**Q: Why does the team table in our Console's Claude Code dashboard list some people by email and others by odd names? And a few teammates are missing.**

The team insights table identifies OAuth users by email address and API key users by key name, so the odd entries are likely key names. Its **Members** column lists only users and API keys with reported Claude Code usage in the selected date range. That range is chosen at the top of the dashboard and defaults to the last 30 days, so a teammate with no reported usage in it won't appear.

The other columns are **Spend**, the per-user total API cost (an estimate; the Cost page has actual costs), and **Lines accepted**, the lines that Edit and Write added or removed in accepted edits.